Logs show the same pattern again and again: long requests end near minute 30, and none of them leaves a token to resume with. If the application uses Resumable Messages (beta) on Claude Models on Google Cloud (Anthropic managed) and has kept the default 60-minute server timeout, the platform may be ending requests before that timeout can pause them. Other conditions can also prevent a token, but this cause has a direct remedy, which is a value from 15 to 29 in `server_timeout_minutes`:

```json
{
  "server_timeout_minutes": 22
}
```